**Searched my laptop for a `ca.crt` file from our Helm-based Claude Enterprise MCP tunnel and found nothing. Where do I read the CA from to get its fingerprint?**

Read it from the cluster. A Helm install on release 3.0.0 or later, without your own server certificate, holds the certificate authority (CA) certificate in the `mcp-tunnel` secret, base64-encoded under the key `ca.crt`. This pipeline extracts, decodes and fingerprints it:

```bash
kubectl -n mcp-tunnel get secret mcp-tunnel -o jsonpath='{.data.ca\.crt}' | base64 -d |
  openssl x509 -noout -fingerprint -sha256 | cut -d= -f2 | tr -d : | tr A-F a-f
```

Substitute your install name for `mcp-tunnel` if it has another one. Installs with your own server certificate instead use the `ca.crt` of the CA that signed the deployed `tls.crt`. Before 3.0.0, the fingerprint comes from your Anthropic account team.